**Preprocessing inside `analyze_scatac`**

The `analyze_scatac` pipeline, from the scvi-tools skill's PeakVI reference in Anthropic's bio-research plugin, prepares a scATAC-seq peak matrix before training. It calculates QC metrics, keeps cells whose `n_genes_by_counts` (peaks per cell, in ATAC data) is above 500, drops peaks seen in fewer than 10 cells, and binarizes the matrix. Afterward it keeps the `n_top_peaks` most accessible peaks, but only when `adata.n_vars > n_top_peaks`.

```python
sc.pp.calculate_qc_metrics(adata, inplace=True)
adata = adata[adata.obs['n_genes_by_counts'] > 500].copy()
sc.pp.filter_genes(adata, min_cells=10)
adata.X = (adata.X > 0).astype(np.float32)
```